**Q: I inherited a Claude Enterprise MCP tunnel with nonstop `tls handshake failed` lines, and I suspect the certificate authority. What do I compare, and what do I do with the result?**

Print the fingerprint of the certificate authority (CA) that your install uses, and compare it with **Certificates** on the tunnel's page. An Owner or Primary Owner opens that page from **Organization settings > Tunnels** in claude.ai.

If the CA isn't active there, the fix depends on why:

- **Your own CA was never added:** ask an Owner to add it to the tunnel.
- **The CA was revoked or has expired:** replace the tunnel's CA.

These steps cover a research preview tunnel only on release 3.0.0 or later.